**Q: Our CI image has an `ant` CLI that nobody has updated in ages. If it's too old for Claude Models on Google Cloud (Anthropic managed), it'll just error out, right? So we'd notice?**

Not necessarily. An `ant` CLI version without support for Claude Models on Google Cloud (Anthropic managed) ignores the `ANTHROPIC_GOOGLE_CLOUD_*` environment variables, which are the ones that set your project and workspace. Two outcomes are possible after that. The request can fail with an authentication error, which is the case you'd notice. It can also be sent to the Claude API using any other credential you've set up, and then it bypasses the Google Cloud offering entirely. The CLI is a valid alternative to an SDK here, but install or update it to the latest version in that image first.